**Questions about Claude's weekly usage limits**

*What is a weekly limit?*
It is one of the usage limits on paid Claude plans, capping how much you can use Claude between one weekly reset and the next.

*Can I avoid it by switching models?*
No. Weekly limits apply across all models. Some plans additionally have a separate weekly limit for Fable.

*Does Claude Code have its own allowance?*
It does not. What you do on claude.ai, in Claude Code and in Claude Desktop all counts toward the same usage limit.

*When does my week begin?*
Your account is assigned a fixed time each week, and the weekly limits reset at that time.

*I subscribed on a Tuesday. Will my reset fall on Tuesdays?*
Not necessarily. The reset day and time hold steady regardless of when your subscription begins or when you start using Claude.

*Do I get the whole allowance every time?*
Yes, you receive your full weekly allowance each cycle.

*Are the limits permanent?*
They can change. Anthropic may adjust usage limits at its discretion in order to manage capacity and keep access fair for all users. Examples include weekly and monthly caps as well as limits on the use of particular models and features. Anthropic also doesn't guarantee uninterrupted service.